A grant writer keeps hitting the length limit in his Claude conversations before a proposal is finished. He has 14 services connected and has started trimming his source documents to make things fit.

Switching modes is worth trying first. Each connector, or connected service, occupies space in a conversation, and Claude's Tool access setting controls how they load. **On demand** is the recommended mode when conversations are hitting length limits, and it is best for large connector libraries of 10 or more. Both descriptions match him.

With On demand, connectors stay unloaded until Claude searches for those relevant to his request, which may add a step before one is used. He opens a chat, types "/", mouses over "Connectors," then "Tool access," and selects On demand, a choice that covers just that conversation.